CA validity on a Claude Enterprise MCP tunnel has a general rule and an option-specific rule. The general rule covers any certificate authority (CA) that you provide: it must be within its validity period. The specific rule says that more than 90 days must remain, and it holds only for the **Your own CA** certificate option. Under **Your own server certificate**, the CA is subject to the general rule alone.